**Q: I've priced out a port with the Claude Code Migration Kit and the figure is high. What drives it, and how should I judge it?**

The Claude Code Migration Kit README attributes most of the cost multiplier to the "review topology," the way review is arranged around the migration work. It asks you to weigh the budget figure against what the spend buys, and its evidence is that in the kit's testing the review topology is where the catches came from. In other words, by the README's account the part that inflates the bill is also the part that caught problems. That finding comes from the kit's own test runs, which are recorded in the repository's `RUN-NOTES.md` file.